The CoinGecko connector is listed in the Claude marketplace on claude.com. A connector gives Claude a set of tools for reaching an outside service, and this one brings live crypto market data into Claude. Its listing sums up the offering in one line: "Live crypto prices, charts, trends, and sector rankings, powered by CoinGecko." The listing page carries an "Add to Claude" link.